A missing HubSpot connection does not have to end a lead-scoring session. Whether HubSpot is not installed, not connected or returning errors, Claude is instructed to state the problem plainly and score a CSV export or a rough pasted list from the owner. When HubSpot works, the pull covers contacts with `lifecyclestage` equal to `Lead` or `MQL` and `hs_lead_status` other than `Unqualified`, with fields taken from reference/hubspot-scoring.md. Both paths make up the first workflow step of lead-triage, a skill in Anthropic's small-business plugin.